**Q: I'm new to this. Claude Code wouldn't publish my artifact because of invalid UTF-8 or some "replacement character". Do I have to fix the file by hand?**

Usually you don't. Claude rewrites the file and publishes again.

Manual work comes in when the file is one you wrote or exported yourself. In that case, save it again as UTF-8. Then look for each `U+FFFD`, the replacement character that is usually left where a character got lost, and put back what the earlier edit, paste, or conversion dropped. The message in the Artifact tool result gives the line and column of the first position to fix. Nothing was published by the refused attempt.